**Everything at my company signs in through SAML, with some LDAP left over. I figured the Claude apps gateway handles any corporate SSO. Right?**

Not quite: the Claude apps gateway is OIDC only. This self-hosted gateway, which lets developers sign in to Claude Code with your corporate identity provider instead of holding API keys or cloud credentials, works with any OIDC-compliant provider. SAML, LDAP, and other non-OIDC authentication methods are unsupported.

If your identity provider is OIDC-compliant, you can use it with the gateway directly. When you need SAML or LDAP, front the gateway with an OIDC bridge, so that the gateway still deals with OIDC while your existing system sits behind the bridge.